A security reviewer evaluating Claude Enterprise may want to see Anthropic's certifications, its penetration test reports, or its compliance documentation. The certifications provided are SOC 2 Type II and CSA STAR. All three kinds of material are published in one place, the Anthropic Trust Center, which serves as the security and compliance overview for a Claude Enterprise deployment.